The `stakeholder-summary` skill in the commercial-legal plugin of Anthropic's claude-for-legal repository gives Claude two options when it finds no output from the `renewal-tracker` skill for the contract being summarized. Claude can run `renewal-tracker` for the contract first and write the summary afterward. Alternatively, it can write the summary without asserting any tracker entry and include the action item "Add to renewal tracker — not yet done." The skill explains that claiming an entry exists when it does not is worse than omitting the reassurance, since the stakeholder would trust a reminder that will never fire.